Nobody in a Claude Enterprise organization has to be blocked on the first day that an AI security server starts returning allow or deny verdicts. To watch those verdicts on live traffic with no action taken, use shadow mode. To inspect just a chosen share of requests, set a rollout percentage. To exempt people, use exclusions, bearing in mind that a member qualifies only when set to **Custom roles** and assigned a chosen role. All three are rollout controls of Inference hooks.